**The `pattern` and `enum` checks**

`pattern` and `enum` are two of the validation kinds available under a schema field's `check` key in clinical-note-extract, the skill in Anthropic's anthropics/healthcare repository that extracts variables from clinical notes. `pattern` takes a `regex` and flags an extracted `value` that doesn't match it. `enum` takes `values` and flags a `value` that is not in the list, and candidate answers should not be put there if the extraction worker shouldn't see them. In the `{kind, ...params}` form, with contents elided:

```
{"kind": "pattern", "regex": ...}
{"kind": "enum", "values": ...}
```